Organizations that already hold an Anthropic commitment can put it toward a deployment product sold through the Claude Marketplace, namely Vercel. Applying a commitment in this way depends on the organization having one in place. Vercel's marketplace listing directs buyers to contact the team to work out which path fits their organization.